# From Input to Execution: A Sequence of Checkpoints

Several controls in Anthropic's guide "Zero Trust for AI Agents" can be arranged in the order that a request meets them on its way to becoming a tool action.

**First, content arrives.** Whether it is user text, an uploaded document or retrieved material, input isolation classes it as untrusted natural language and validates it before it affects the agent. The guide points to Microsoft's Spotlighting technique, which lowers indirect prompt injection success from over 50% to under 2% by clearly delimiting untrusted content.

**Second, the agent selects a tool.** Tool allow-listing compares the choice against an explicit list of tools permitted for that agent's function, and deny-by-default rejects anything unlisted. The check belongs in two places: in allow/deny permissions at the agent level, and outside the agent in case the agent or its environment has been compromised.

**Third, the arguments are inspected.** Both the agent side and the tool side should validate parameters before execution, rejecting values that exceed expected ranges or contain suspicious content.

**Fourth, high-risk calls wait for a person.** The invocation pauses for human review, with a clear description of the intended action on display. The approval decision is logged to support later forensics.

**Fifth, the tool runs in a sandbox.** Container sandboxes and/or microVMs, with restricted network access, limited file system mounts and syscall filtering, contain the impact of a compromised tool.

**Throughout execution, usage is watched.** Rate limiting and spending controls guard against resource exhaustion attacks. Where possible, circuit breakers halt execution when usage exceeds defined thresholds or, if attribute-based access control (ABAC) is implemented, when behavior deviates from approved baselines. The guide cautions that rate limits "are friction, not barriers": they buy time but will not stop a determined agentic attacker.